# Decision Guide: Scoping a Comps Spreadsheet by Sector

Before building a comparable company analysis (a peer-benchmarking spreadsheet), the sector determines which columns to plan. The guidance here comes from the comps-analysis skill in Anthropic's anthropics/financial-services repository.

**If the peers are industrial companies,** add backlog, order book trends and geographic mix. Put the weight on ROIC (return on invested capital), asset turnover and cyclical adjustments.

**If they sell to consumers,** the additions are same-store sales, customer acquisition cost and brand value, and the emphasis goes to revenue growth, gross margins and inventory turns.

**If they are healthcare companies,** include R&D/Revenue, pipeline value and regulatory status. EBITDA margins (earnings before interest, taxes, depreciation and amortization over revenue), growth rates and reimbursement risk deserve the attention.

**If they are software or SaaS businesses,** bring in ARR (annual recurring revenue), Net Dollar Retention and CAC (customer acquisition cost) Payback Period. The skill emphasizes the Rule of 40, a benchmark combining growth and margin, along with free cash flow margins and gross margins above 70%.

**If a column has no clear purpose or a peer has a different business model,** leave it out, because the skill lists both as mistakes. Outdated data used without disclosure is also on that list, as are hard-coded inputs lacking a comment that cites the origin or explains the assumption, and missing hyperlinks to SEC filings or data sources when they are available.

**When planning time,** the skill's six-step workflow gives gathering data the largest share, 60-90 minutes. Setting up the structure, building formulas and quality control each take 30 minutes, while adding statistics and documentation each take 15. The order runs structure, data, formulas, statistics, quality control, documentation.